**Q: I assumed Claude would put the file's bytes in the tool arguments. How does my Python MCP server actually get an upload started?**

An upload to a Claude connector takes two calls. When `params.request_state is None`, the call is the first one, and your tool answers with an upload target: a signed URL from your own `create_target` function. With the low-level `Server` in `mcp` 2.3.0:

```python
FILES = "io.modelcontextprotocol/files"

file = params.arguments["file"]
url, request_state = await create_target(params, ctx)
target = {
    "fileId": file["id"],
    "url": url,
    "headers": {"Content-Type": file["mimeType"]},
    "credentials": "omit",
}
return {
    "resultType": "input_required",
    "requestState": request_state,
    "_meta": {FILES: {"uploads": [target]}},
}
```

A call that carries `request_state` goes to your `second_call` function. If a first call's file includes `data`, Anthropic's sample refuses it with a `complete` result that has `isError: True`. The extension is experimental.